**So the fix for unattributed requests on `bedrock-runtime` is simply to bump `AnthropicBedrock` to the newest release?**

That can be the fix, but do one check first. Some models need an earlier SDK version, so find out whether any model you call on Claude on Amazon Bedrock (`bedrock-runtime`) is among them before upgrading.

The version matters because only the latest `AnthropicBedrock` client handles the user profile ID, which ties a request to an end customer, the way the `bedrock-mantle` client does. With an earlier version, the request stays unattributed unless you add the ID yourself. If you have to stay on an older client, that manual step is what gets `user_profile_id` into the request body, the place Amazon Bedrock reads it from.